Proofreading a publisher's whole backlist was supposed to have $500 of room, yet the job paused after spending $5. The developer had typed `"500"` as the spending cap.

In Claude Managed Agents (beta), a session budget caps what one session spends, including dynamic workflow runs, where the agent spreads a big job across many agents. The budget's `max_list_cost.amount` is counted in cents:

| `max_list_cost.amount` | Cap |
|---|---|
| `"500"` | $5 |
| `"25000"` | $250.00, not $25,000 |
| `"50000"` | $500 |

The publisher's session already has a budget, so raising the amount to `"50000"` resumes the runs that the budget paused. For later jobs, multiply dollars by 100 when creating the session. Creation is also the only time to set one, since a budget can't be added to an existing session.